**Q: Where do I set the owner on a Claude Files API upload so that only the end user who sent it can use it?**

That ownership record belongs in your application. The Files API doesn't scope files to an end user, a conversation or a session. Its unit of access is the workspace, and any API key with access to a workspace can access any file uploaded there.

When a user uploads something, have your server store a mapping between that user and the returned `file_id`. On later requests, the server finds the ID from that mapping. Treat file IDs as server-side references, and never accept one from an end user or another untrusted source. Files that must stay separate need their own workspace, accessed only with keys scoped to it.